The `matcher` of a Claude Code `ConfigChange` hook, which runs when a configuration file changes during a session, selects the configuration source. It has five values:

| Matcher | Fires when this changes |
| :- | :- |
| `user_settings` | `~/.claude/settings.json` |
| `project_settings` | `.claude/settings.json` |
| `local_settings` | `.claude/settings.local.json` |
| `policy_settings` | `managed-settings.json` or a file in `managed-settings.d/` |
| `skills` | A Markdown file in your user or project `.claude/skills/`, `.claude/commands/`, or `.claude/agents/` folder |